`ANTHROPIC_API_KEY` is the environment variable from which the end-to-end tests of the Claude Agent SDK for Python get a valid Anthropic API key. The tests, kept in `e2e-tests/` of anthropics/claude-agent-sdk-python, require it to be set before they run:

```bash
export ANTHROPIC_API_KEY="your-api-key-here"
```

Leaving the variable unset does not cause the tests to be skipped. They fail instead, with the error "ANTHROPIC_API_KEY environment variable is required".